A runner in a Claude Code self-hosted environment (public beta, Team and Enterprise plans) splits its plain-text, non-JSON output across two streams. After logging initializes, lifecycle entries such as `[runner:fatal]` lines go to stdout, while debug output goes to stderr. Earlier than that, failures with the base directory appear on stderr. Collect both streams, either through your platform's log collection or by passing `--log-file`, which has the added effect of letting `self-hosted-runner doctor` tail them.